**Bedrock client region precedence in `anthropic` 1.x, Python. Short version?**

Three sources, tried in this sequence until one supplies a region:

1. The `aws_region=` argument on `AnthropicBedrock` or `AsyncAnthropicBedrock`.
2. The `AWS_REGION` / `AWS_DEFAULT_REGION` environment variables.
3. The region configured for the boto3 session / `aws_profile`.

In practice, an explicit argument beats the environment, and the environment beats the profile. For example, this client uses `eu-west-1` even if the shell exports a different `AWS_REGION`:

```python
client = AnthropicBedrock(aws_region="eu-west-1")
```

When all three come up empty, there is no default to land on: 1.x raises `ValueError` while the client is being constructed, where 0.x warned and used `us-east-1`.